DNS and the cloud metadata server are two paths that the self-hosted Agent Proxy for Claude Code (public beta) doesn't close. Block both for the account that sessions run as or, in Kubernetes, for the pod that they run in. A pod's own node is a related path: some Kubernetes network plugins still let a pod reach the node it runs on. Because behavior depends on the plugin, test these paths on your runners instead of assuming that they're closed.